**"Keep-alive timeout": implementation and network checks**

"Keep-alive timeout" is the message a Zoom RTMS (Real-Time Media Streams) bot's connection can close with, according to the RTMS Bot guide in the partner-built Zoom plugin. Besides adjusting `keepalive_timeout_ms` and `keepalive_interval_ms`, the guide lists two further checks. One is to verify that the ping/pong implementation is correct, meaning the code that handles the keep-alive pings and their replies. The other is to check that a firewall or proxy is not blocking WebSocket pings.